**The fail-loud rule, shown in Python**

The fail-loud rule governs what an eval runner for a Claude-powered application does when a successful case lacks a required field: raise an error and leave the row unwritten. A plain Python sketch:

```python
def check_successful_row(row):
    for field in ("cost_usd", "latency_s", "usage"):
        if field not in row:
            raise ValueError(f"missing required field: {field}")
```

Calling this check before the write step means an incomplete row never reaches the results. The three names here are example required fields.